PHP's `pushMessages` method on the Claude API tool runner (beta) lets your code answer Claude's tool calls in place of the runner, which is known as a take-over. It receives two turns: the yielded assistant content and a user turn holding your `tool_result` blocks.

```php
$runner->pushMessages(
    ['role' => 'assistant', 'content' => $message->content],
    ['role' => 'user', 'content' => $toolResults]
);
```

It prevents the tool function from running on one condition: `$toolResults` must contain a `tool_result` for every call. If only the assistant turn is pushed, the runner goes on to execute the tools.